**The `cma-sandboxes` Helm chart**

`cma-sandboxes` is the Helm chart that installs the self-hosted sandboxes of Claude Managed Agents on Kubernetes. Every sandboxes release, tagged `sandboxes-v<version>`, publishes the chart to this address:

```
oci://us-docker.pkg.dev/anthropic-public-registry/sandboxes/charts/cma-sandboxes
```

A single Helm release of the chart holds the sandboxes of one environment, and it lives in a namespace of its own.